**`session.close()` and manual cleanup**

`session.close()` is the method for manual cleanup in the V2 session API of the TypeScript Agent SDK. The session is created with an ordinary `const` declaration, used, and then closed with an explicit call.

```typescript
import { unstable_v2_createSession } from "@anthropic-ai/claude-agent-sdk";

const session = unstable_v2_createSession({
  model: "claude-opus-4-7"
});
// ... use the session ...
session.close();
```

Run as written, this snippet prints nothing, since it sends no messages. It applies to Agent SDK 0.2.x; version 0.3.142 removed the V2 session API, which is no longer supported.